**Sending a string or a stream of messages to Claude Code from TypeScript**

An application built on `@anthropic-ai/claude-agent-sdk` can give Claude Code its input in two forms: one plain string, or, in streaming mode, an async iterable of `SDKUserMessage` values. Both forms go in the same place, the `prompt` field of the object passed to `query()`. Configuration travels beside it in `options`, which has the type `Options` and can be omitted.

```typescript
import { query } from "@anthropic-ai/claude-agent-sdk";

for await (const message of query({
  prompt: "Hello",
  options: { maxTurns: 3 },
})) {
  console.log(message);
}
```